**`agent.message` may not carry long between-tool text**

`agent.message` is the Claude Managed Agents (beta) event that brings the agent's text to your client, including updates written between tool calls. On some models, such as Claude Opus 5.5, a longer update might not arrive that way. The client gets an `agent.thinking` event instead, and that event has no text. Apps that display these updates to users should prompt the agent to limit each one to a short sentence.